Spellbook builds its contract product on foundation models, mostly Claude models, and has no model of its own; the team tried fine-tuning early and abandoned it. CEO Scott Stevenson said, "We've built an incredibly differentiated product by building on top of foundation models and capturing the gains of their continued improvement." Anthropic's case study adds that each new model has pushed the ceiling higher and that Spellbook is built to capture whatever comes next.